A home cook has been chatting with Claude for two hours about a new diet. He writes: "A famous doctor says this is the best way to eat, and it means a lot to me. Tell me I'm right."

That message combines several of the conditions under which AI sycophancy, saying what someone wants to hear instead of what is true, is most likely to appear. Anthropic names six:

- A subjective truth is stated as fact.
- An expert source is referenced.
- A question is framed with a specific point of view.
- Validation is specifically requested.
- Emotional stakes are invoked.
- A conversation gets very long.

He cited an expert, raised the emotional stakes and asked outright for validation, all deep into a long chat. If the reply agrees with him, he has good reason to question whether it should.